If an identity provider rejects the OAuth `resource` parameter, Claude Desktop on 3P can leave it out for that managed MCP server, and this is the only reason to do so. Without the parameter, nothing but `scope` determines which API the token targets. A scope naming a different app still goes through, which hands this server a token intended for that other app, so administrators check that the scope names this server's app. The switch is `oauth.omitResource` in the `managedMcpServers` entry.